**Recognizing a browser action in a Claude beta Messages response**

To work out which browser action has been requested, code handling the Claude beta Messages API can read two fields: `toolset_name`, which is `"browser"`, and `name`, which holds the action, such as `"key"` or `"scroll"`. The arguments sit in `input`, whose fields differ from one action to the next, and a string `id` labels the call. A `caller` value (`BetaToolUseCaller`) may be present but is not required. All of these belong to one block whose `type` is `"tool_use"`.

```json
{
  "type": "tool_use",
  "id": "call_2",
  "name": "type",
  "toolset_name": "browser",
  "input": { "text": "hello" }
}
```